**Q: Would "circulate and observe" count as the formative check in a k12-lesson-differentiation science plan? That's what I've always written.**

It would not pass. The Formative Check in the science teacher plan of Anthropic's `k12-lesson-differentiation` skill has two required elements. The first is a mid-lesson checkpoint during the investigation or sense-making phase that names a specific trigger or artifact, such as scanning three notebooks once the observation table is complete. The second is an exit ticket with explicit sort criteria stating what a student must produce or demonstrate for that lesson's Performance Expectation (PE), sorted into Got it, Almost there and Needs re-teaching. Generic bucket labels without lesson-specific criteria also fail the requirement.